**We sometimes run Claude Code in `bypassPermissions`. I assume nothing can keep it from reading files outside the project in that mode?**

One setting can. Set `permissions.blockReadsOutsideWorkingDirectories` to `true`, and Claude's file tools will refuse to read paths outside the working directories (the primary directory plus any you've added). The block holds in every permission mode, `bypassPermissions` included.

```json
{
  "permissions": {
    "blockReadsOutsideWorkingDirectories": true
  }
}
```

Know its two limits. Files that Claude Code itself needs remain readable, even when they're located elsewhere. And the key has no say over MCP servers: it doesn't restrict which files an MCP server opens.